# Briefing: Trust Boundaries in the Vercel Sandbox Quickstart

**Subject.** The Vercel self-hosted sandbox quickstart in Anthropic's `anthropics/claude-quickstarts` repository, in which a Vercel Function drains a self-hosted environment's work queue and runs managed-agent sessions in Vercel Sandboxes.

**Who can spend your money.** The quickstart gives a direct warning: "The environment is the unit of trust." Any person able to create a session in your workspace with this `environment_id` gets a Sandbox, and that Sandbox is charged to your Vercel bill.

**What the function accepts.** The entry point, `api/webhook.ts`, handles `POST` alone. It enforces a 1 MiB cap on the body and a signature check before polling the queue. Work items are screened as well: if the environment is wrong or the ID is not in the expected shape, the item is skipped. A bad item is logged and passed over, so it cannot wedge the rest of the queue.

**What the sandbox holds.** The agent runs arbitrary bash and can read whatever its Sandbox contains. For that reason the environment key stays in the function, and the Sandbox gets only the work item's per-session `secret`, whose sessions token is scoped to that single session. A work item with no secret is force-stopped and logged as `REFUSED`, unless `ALLOW_ENVIRONMENT_KEY_IN_SANDBOX=true` is set, which is advised only when every session in the environment trusts every other.

**Where the sandbox can connect.** Egress, meaning outbound network access, follows a policy that allows the Anthropic API host and `registry.npmjs.org`. Further hosts required by tools have to be added in `Sandbox.create()`.